**Q: Our ads have copy plus an image. With the Claude Cookbook moderation design, am I looking at one call for text and another for the picture?**

One call covers both. The extractor stage in the Claude Cookbook guide "Content policy enforcement with Claude" calls Claude once per piece of content, and that call reads the text and the image together. It uses structured outputs to return typed fields defined by your extraction schema. In the ad example those fields include `headline_text` (a string), `disclaimer_present` (a boolean) and `text_coverage` (low, medium or high). In the Python notebook you import the stage like this:

```python
from pipeline import extract_fields
```

The extractor only reports facts about the content. The verdict comes afterward from a rule engine that calls no model.